An agency producer is planning an ad that shows three products and runs across several segments, with the same voice speaking throughout. She needs to know which video model can hold that together.

According to the QuickDesign skill in the anthropics/claude-plugins-community repository, `seedance-2.0-r2v` (Seedance 2.0 reference-to-video, R2V) preserves three primitives, or building blocks, that the skill depends on:

- the `@Image1` reference grammar
- a repeatable `--reference-image` flag for multi-product videos
- `--reference-audio` voice continuity for multi-segment videos

Her three products call for repeating `--reference-image`, and her single voice across segments calls for `--reference-audio`. The skill says that `seedance-2.0-i2v`, Seedance 2.0 Image-to-Video, "silently forfeits all three," which is its stated reason for not letting i2v be picked quietly over R2V.